The `fallbacks` request parameter conflicts with client-side fallback, the beta middleware in the Claude SDKs that retries refused Messages API requests on models you list. If a client has that middleware installed and a request sets `fallbacks`, an error is raised. Such requests need a client created without middleware. In Python, an app that sends both kinds of request can keep two clients:

```python
from anthropic import Anthropic, BetaRefusalFallbackMiddleware

with_middleware = Anthropic(
    middleware=[BetaRefusalFallbackMiddleware([{"model": "claude-opus-4-8"}])],
)
plain = Anthropic()  # for requests that set fallbacks
```